**Keeping a conversation's prompt cache in a new background session**

Sending the worktree briefing as a message, rather than altering the system prompt, is what lets a new background session in Claude Code hold on to the prompt cache of the conversation it came from. Anthropic made this improvement in Claude Code 2.1.257, and it applies to sessions created with the `/fork` command.